**Q: Who actually uses Dust, and at what scale?**

Anthropic's case study on Dust, the European platform for building and managing AI agents, names Datadog, Vanta and 1Password as examples of companies whose teams use it. According to that case study, teams at companies like these had together deployed more than 300,000 agents. The figure is a combined total as of the case study, not a count for any single customer. The agents in question are the ones teams build in Dust's shared workspace and connect to their company knowledge, tools and workflows.